**Q: Where do subagents go in `client.beta.agents.create`? And if I only configure subagents, are background workflows off? (Python SDK, Claude Managed Agents)**

They go in the `multiagent` argument. Here `reviewer_agent` and `test_writer_agent` are agents created earlier:

```python
lead_agent = client.beta.agents.create(
    name="Engineering Lead",
    model="claude-opus-5-6",
    system="Delegate code review to the reviewer agent and test writing to the test agent.",
    tools=[{"type": "agent_toolset_20260401"}],
    multiagent={
        "type": "multiagent_20261001",
        "subagents": {
            "type": "enabled",
            "predefined_agents": [
                {"type": "agent", "id": reviewer_agent.id},
                {"type": "agent", "id": test_writer_agent.id},
            ],
        },
    },
)
```

Workflows are not off. The `multiagent_20261001` type enables dynamic workflows by default, so this lead can also plan large work that runs many agents in the background unless you turn them off. Managed Agents is in beta, and Amazon Bedrock doesn't support this type.